**Python dev here. How would I ask Claude on Bedrock to summarize a conversation on request, and is that feature stable?**

The feature is compaction on demand. On Amazon Bedrock's `bedrock-runtime` endpoint it is in beta, works only on supported models, and runs through the InvokeModel API, not Converse. Anthropic's Python SDK calls InvokeModel and puts the beta name in the request body:

```python
from anthropic import AnthropicBedrock

client = AnthropicBedrock(aws_region="us-west-2")

response = client.beta.messages.create(
    model="global.anthropic.claude-opus-4-6-v1",
    max_tokens=16000,
    betas=["compact-2026-09-04"],
    messages=[
        {"role": "user", "content": "Name the main entities for a library app."},
        {"role": "assistant", "content": "Book, Author, and Loan."},
        {"role": "user", "content": "Now suggest field names for Book."},
    ],
    compaction={"type": "summarize"},
)
print(f"Stop reason: {response.stop_reason}")
```

Install with `pip install -U "anthropic[bedrock]<2"`. The latest SDK sends API version `2026-10-21` by default, and models numbered 4.6 or lower, such as Claude Opus 4.6, can return a 400 error for it on Bedrock.